Dispatchers at a plumbing company use an agent on Claude Sonnet 5.5 that looks up technician schedules and parts stock through tools. They want it to start the lookups without deliberating first. The developer sends `{"type": "disabled"}` in the `thinking` field and receives a 400 error.

Claude Sonnet 5.5 thinks adaptively by default, and it rejects both `"disabled"` and `"enabled"`. Its way to turn off up-front thinking is `"between_tools"`, under which progress updates come back with text:

```json
{
  "thinking": {"type": "between_tools"},
  "output_config": {"effort": "medium"}
}
```

Two limits apply. The value works at `low`, `medium`, and `high` effort (the setting for how much work goes into the response), but `xhigh` or `max` returns a 400 error. It is also exclusive to Sonnet 5.5, so the same request fails with a 400 error on any other Claude model.